**Infringement and invalidity charts compared in the `/claim-chart` skill**

The `/claim-chart` skill of Anthropic's litigation-legal plugin (repository anthropics/claude-for-legal) maps patent claim elements against an accused product with `--infringement` or against prior art with `--invalidity`. Its instructions to Claude differ between the two in evidence, labels and extra checks.

| | Infringement | Invalidity |
|---|---|---|
| Evidence | Documentation, manuals, data sheets, source code, teardowns, deposition testimony, expert reports | Column/line for US patents, paragraph for published applications, page/figure for non-patent literature |
| Exclusive labels | `doe` | `anticipation`, `obviousness-combination` |
| Extra check | Paired doctrine of equivalents (DOE) row | Whether the reference qualifies as prior art |

On the infringement side, `doe` marks an equivalent under function-way-result or insubstantial differences, and it never appears in an invalidity chart. Step 4.5 calls for a paired DOE candidacy row for each `literal` element whose accused feature is structurally similar without being literally identical, or whose literal mapping turns on a contested construction. The row may be left out as inapplicable only when the element reads literally on the accused product beyond dispute.

On the invalidity side, the skill defines `anticipation` as every element found in a single reference, arranged as claimed, citing *Net MoneyIN, Inc. v. VeriSign, Inc.*, 545 F.3d 1359 (Fed. Cir. 2008). It uses `obviousness-combination` when a secondary reference supplies the missing element, and a motivation to combine is required under *KSR Int'l Co. v. Teleflex Inc.*, 550 U.S. 398 (2007). Claude is also told to flag whether each reference qualifies under §102(a)(1), (a)(2) or (b), with attention to AIA versus pre-AIA cutoffs. A reference whose status is not obvious is marked `prior-art-status: needs-evidence`.